Suppose an operations service should respond whenever a new agent version is published, a scheduled run fails or a deployment gets paused. In Claude Managed Agents, polling for those changes stopped being necessary on June 30, 2026. The changes belong to the agent, deployment run and deployment lifecycles, and on that date all three came under the coverage of webhooks.